A dental-supply wholesaler has an order-entry assistant built on Claude. Its engineer is writing a runbook for putting Claude data under a key in the company's own Azure vault. One line still reads "Anthropic's app ID: ask around," and the engineer plans to fill it in from whoever replies first.

That line has one correct answer. In a customer-managed encryption key (CMEK) setup with Azure Key Vault, Anthropic reaches the key through a multitenant application with a published identity:

- **Name:** `anthropic-cmek-client-us`
- **Client ID:** `8635ae1a-3e5d-44e8-a4ed-e0f614466f87`

The engineer should put exactly these two values in the runbook and grant key access to nothing else. A client ID or name that arrives by email or chat must never be used. The same ID appears in the Azure CLI command that creates Anthropic's service principal in the Entra tenant:

```bash
az ad sp create --id 8635ae1a-3e5d-44e8-a4ed-e0f614466f87
```